Midway through a tool loop, a game-modding agent receives a declined reply. Its code treats the reply like any other: it saves the turn and points the next short request at it.

On a message thread (beta, `message-threads-2026-08-12`, Claude's Messages API), where the server stores the conversation between requests, a reply with `stop_reason == "refusal"` should not be continued. When you manage `thread` yourself in Python, check for it before touching `history`, your own copy of the conversation, and clear `previous_id`, the stored response id:

```python
# inside the function that sends a turn
if reply.stop_reason == "refusal":
    previous_id = None
    return reply  # history is left unchanged
```

With no previous id, the next turn goes out as a full-conversation request with `thread={"type": "create"}`. Leave out or rephrase the refused messages on that turn. A pending `tool_use` is the exception: it still needs a `tool_result`.